`add` and `remove` on `client.beta.organization.telemetryDestinations.workspaces` are beta methods in the Anthropic TypeScript SDK that add a workspace to a telemetry destination or remove it. Both target /v1/organizations/telemetry_destinations/{destination_id}/workspaces/{workspace_id}. `add` is a POST returning `BetaTelemetryDestinationWorkspace`, and `remove` is a DELETE returning `BetaDeletedTelemetryDestinationWorkspace`. Their first argument is `workspaceID`, which differs from `workspaces.list`, where the first argument is `destinationID`. Below, `client` is an SDK client.

```ts
await client.beta.organization.telemetryDestinations.workspaces.add(workspaceID, { ...params });
await client.beta.organization.telemetryDestinations.workspaces.remove(workspaceID, { ...params });
```